**An empty allow list is different from no list**

An administrator who deletes the final item from a saved allow list in the Enterprise Admin Console may expect Claude Desktop 3P to drop the limit. What remains is a list that's still in force with nothing on it, which permits no entries at all. This behavior applies to **Allowed plugin MCP servers** and **Allowed workspace folders**. The control that actually removes the restriction is in that list's row and is labeled **Not set**.